Giving a Claude agent session access to an uploaded file can be done by mounting that file into the sandbox of the session, or by sending a `user.message` event that names the file by its `file_id`. These are the two routes through which Managed Agents consume content stored with the Claude Files API.